**Giving groups staged access to claude.ai/design**

An Enterprise admin who wants a few designers working at claude.ai/design before everyone else can stage that access with custom roles. The relevant permission is the Design capability, which sits under Artifacts. This role-based control over standalone Claude Design is an Enterprise plan feature. To turn the standalone tool on, an admin finds "Claude Design [standalone]" and switches on "Enable for your organization". Keep in mind that the standalone version is closing.